`AssumeRole` calls in AWS CloudTrail show who enters the IAM roles that your setup created for an Amazon S3 bucket used with Enterprise Frontier Safeguards (beta) on Claude Platform. Every one of those calls should come from the Anthropic AWS account that your setup file named. In the Claude Console's setup files, that account is `804820989669`. Report any other caller to your Anthropic account team.